Quality may slip a little when more user messages are grouped into each moderation prompt sent to the Claude API, even as the cost can come down. Consider a marketplace that screens seller listings this way and is deciding how many to include per request. It might have to try several group sizes before settling on the one that best fits its own needs. The setting being tuned in those trials, the count of messages per prompt, is the batch size.